After a merger, a developer at a regional bank inherits a setup checklist for the tool that caps each employee's Claude spending. One line reads "switch on usage credits first", and nobody remembers whether it applies to the newly acquired branch network, which has its own Claude Enterprise organization.

The tool runs on the Spend Limits API, which requires a Claude Enterprise plan, and the usage-credits step depends on how that plan is billed. An organization on a seat-based Enterprise plan must turn on usage credits, in claude.ai Organization settings. An organization on a usage-based Enterprise plan does not need to set up usage credits.

The checklist should begin by establishing the billing type. The help article "How am I billed for my Enterprise plan?" at https://support.claude.com/en/articles/11526368 explains how to tell whether a plan is usage-based or seat-based.